A law firm or in-house legal team writing its very first AI policy is advised to begin with six sections rather than ten. Scope, Permitted and prohibited uses, Approval and review, Disclosure and Data handling (items 1 to 5) go in, along with Review cadence and ownership (item 9). The other four, covering training and certification, incidents and reporting, enforcement and a glossary, fall under the advice "Skip the rest for v1." That recommendation is the default starter pack of policy-starter, the AI policy drafting skill in the ai-governance-legal plugin of Anthropic's claude-for-legal repository.